**Q: What output formats does LlamaParse produce? And do I always get the whole document back?**

LlamaParse can parse an entire document into structured markdown, JSON, or HTML. Its Claude marketplace listing describes that output as ready for downstream agentic reasoning, meaning the later steps an agent such as Claude takes with the content.

Getting everything back is not the only option. LlamaParse can also extract a defined schema of information from a long document, where a schema is a specification of the information you want. Extraction pulls out only what is relevant. Parsing therefore suits cases where the full document is needed in structured form, and extraction suits cases where selected pieces of a long file are enough.